**Q: If the signature and issuer on a Claude Tag identity token check out, it's from our org, right?**

No. Every organization's Claude Tag identity tokens come from the same issuer, so a valid signature and `iss` don't show whose token it is. Your authorization server must also make the subject check. At minimum, reject every token whose `sub` doesn't start with your **Subject prefix**:

```text
wimse://identity.anthropic.com/org/<your organization ID>/agent/
```

An equivalent approach is to pin `iss` and reject every token whose `tenant` claim isn't your organization ID.

Nothing tests this for you. The connection check, a probe the console runs when a gateway is connected, doesn't run for token endpoints.